**Marking a skipped `AskUserQuestion` question**

When a question from `AskUserQuestion` is skipped, a TypeScript Agent SDK application can flag it with `unanswered`, provided the Claude Code CLI supports that marker. Support is announced on the init message, `SDKSystemMessage`, through its `capabilities` array. The entry to look for is `ask_user_question_unanswered_v1`, which Claude Code lists starting with v2.1.312.

```typescript
import { query } from "@anthropic-ai/claude-agent-sdk";

for await (const message of query({ prompt: "Hello" })) {
  if (message.type === "system" && message.subtype === "init") {
    const canMarkUnanswered =
      message.capabilities?.includes("ask_user_question_unanswered_v1") ?? false;
    console.log(canMarkUnanswered);
  }
}
```